**Labeling a folder of PDF instructions so Claude can find it**

A freelance developer is building a tool for a sailing school that pulls tables out of tide PDFs and fills in course sign-up forms. The instructions are written, but she needs the exact format for the header that identifies the package.

In Agent Skills, that header is YAML frontmatter. It sits between two `---` lines and holds a `name` and a `description`:

```yaml
---
name: pdf-processing
description: Extract text and tables from PDF files, fill forms, merge documents. Use when working with PDF files or when the user mentions PDFs, forms, or document extraction.
---
```

Here `name` is `pdf-processing`. The first sentence of the `description` states what the Skill does, and the second states when to use it. Claude loads both fields at startup, includes them in the system prompt and matches requests against the `description`.